Priya builds internal tooling and starts Claude Code with a deliberately narrow set of configuration sources so that her runs are reproducible. She now wants several Claude Code instances to work on a task together, and she needs to know whether the extra instances will respect that narrowing or read everything.

The feature involved is Claude Code agent teams, which is experimental and stays off until `CLAUDE_CODE_EXPERIMENTAL_AGENT_TEAMS=1` is set. A lead session spawns teammates, and when Priya starts the lead with the `--setting-sources` flag, the teammates load from that same restricted list of sources.

The version matters if she uses split-pane teammates, the display mode where each teammate has its own pane. Before Claude Code v2.1.281, split-pane teammates loaded every settings source. Priya should confirm that she runs v2.1.281 or later before counting on the restriction in that mode.